**Telling a self-hosted server what a model can accept**

An operator describes a model's capabilities to a self-hosted Claude Managed Agents server by answering five questions in the model's entry under `models.settings`:

- Does it take an effort level? `effort_supported`
- Does it take `speed: "fast"`? `fast_supported`
- Does it take `inference_geo`? `inference_geo_supported`
- Can a request force it to call one tool? `forced_tool_choice_supported`
- Can its sessions accept `system.message` events? `system_message_supported`

The last answer should be `true` only once the inference provider is confirmed to accept a `system`-role message on the model.